Printing the CA fingerprint, which identifies the certificate authority (CA) of one install, is done install by install during a Claude Enterprise MCP tunnel check. How you point at an install depends on how it was deployed. For a Helm install, supply that install's own name and its own cluster context. For a Docker Compose install, work from that install's own deployment directory.